Fatima, a data analyst at a bank's service desk, is asked to build a dashboard covering past emails, chats, texts, phone calls and work items handled in Zoom. She needs to know where each kind of history lives.

The Logs tag of the Zoom Contact Center API, listed in the Zoom plugin's reference in Anthropic's knowledge-work-plugins repository, has five endpoints, all GET:

```
/contact_center/email/messages       getEmailMessageHistory
/contact_center/messaging/messages   getMessageHistory
/contact_center/sms                  listSMS
/contact_center/voice_calls          listVoiceCall
/contact_center/work_item/messages   getWorkItemMessageHistory
```

In order, these return email message history, message history, SMS logs, voice call logs and work item message history. Each kind has its own path, so her pipeline makes five separate reads against `https://api.zoom.us/v2`.